"User Product" is a defined term in section 6 of the GNU GPL v3.0, which anthropics/skills reproduces for FFmpeg 7.0.2. It means either a "consumer product", that is, tangible personal property normally used for personal, family or household purposes, or anything designed or sold for incorporation into a dwelling. Doubtful cases about consumer products are resolved in favor of coverage. "Normally used" refers to a typical or common use of that class of product, regardless of the particular user. Substantial commercial, industrial or non-consumer uses do not change the status unless they are the product's only significant mode of use.